User consent is required for several Claude Platform on AWS settings in one way of configuring Claude Desktop on 3P. Among them are the workspace's ID (`inferenceAnthropicAwsWorkspaceId`), the four AWS SSO keys (`inferenceBedrockSsoStartUrl`, `inferenceBedrockSsoRegion`, `inferenceBedrockSsoAccountId`, `inferenceBedrockSsoRoleName`), the profile keys (`inferenceBedrockProfile`, `inferenceBedrockAwsDir`, `inferenceBedrockAwsCliPath`), and the two script paths (`inferenceCredentialHelper`, `inferenceCredentialHelperWindows`). These belong to the keys that require user consent when the deployment uses a bootstrap server.